The hard tail of a Claude workload is its small group of most difficult tasks, and it drives what the workload costs. When weighing candidate models on Claude Platform, run the comparison on the hardest tenth of your tasks rather than on the median, or typical, task. Failures are part of the reason, but the tail is also where money goes when every task succeeds. Anthropic saw this in a 20-problem run of the WideSearch benchmark, where two problems carried 43% of the spend.